Running `az keyvault show` with the query below checks an Azure Key Vault before it holds a customer-managed encryption key (CMEK) for Claude. Run it ahead of the other setup commands, in either the Azure CLI or Cloud Shell:

```bash
az keyvault show --name <your-vault-name> \
  --query "{sku:properties.sku.name, rbac:properties.enableRbacAuthorization, purge:properties.enablePurgeProtection, pub:properties.publicNetworkAccess, net:properties.networkAcls.defaultAction, ipRules:properties.networkAcls.ipRules, uri:properties.vaultUri, tenantId:properties.tenantId}"
```

The output reports the SKU, RBAC authorization, purge protection, and network settings. Copy two of the values it returns: `uri`, which is the vault URI, and `tenantId`.